**While debugging my MCP client's OAuth login, I noticed the redirect carries an `iss` value next to the code. Where does that come from, and should I care?**

The standard to read is RFC 9207, Authorization Server Issuer Identification, one of the specifications beneath Model Context Protocol (MCP) authorization. You should care, because the client validates that value.

In the flow for HTTP-based transports, the MCP client records the issuer before it opens the authorization URL in the browser. After the user logs in and consents, the authorization server (the service that issues tokens) redirects with the authorization code and `iss`. The client validates `iss` first, and then exchanges the code for an access token.